**Whose HubSpot login does Claude Tag use?**

*I assumed that when I ask Claude about a deal in a channel, it goes into HubSpot as me. Or does it borrow the account of the admin who set it up?*

Neither. With the HubSpot connector for Claude Tag, Claude has a credential of its own and doesn't connect with any person's credential, whether that person is you or the admin. The credential is a token from a private app that an admin creates in HubSpot and enters in the connect form as "Claude's private app token". In HubSpot's audit log, that private app acts as its own identity.